Whether a team works in a classic claude.ai project, which bundles chats, or in the new projects experience, where Claude coordinates related work in one ongoing conversation, its project can carry labels such as `cost_code`. No separate set of endpoints is needed for either kind. The differences lie in the ID: `claude_proj_` begins a classic project's ID, and `chan_` begins the other's. Certain projects remain unreachable and give a `404` error, with projects protected with trusted devices as one example. Both kinds are otherwise served by the project tag endpoints of the Admin API, a beta for eligible Claude Enterprise organizations.